A banned-word list guards the Claude-based helper in a home-brewing supply shop's app. It stops "homework" and "essay," yet shoppers still get poems and coding help by phrasing things differently. Nothing inspects the answers on their way out.

Screening is the guardrail that fits. For a non-promptable offering on Claude Platform, which needs limits that the product enforces, screening runs in both directions. A lightweight model checks what end customers send, and it also checks what Claude returns. Anything outside the task gets declined, whether it is an off-topic request or an off-topic reply. The developer replaces the word list with two checks: one before the request reaches Claude, asking whether it concerns brewing supplies, and one before the reply is shown. Anthropic's "Mitigate jailbreaks and prompt injections" guide shows how to check what end customers send.